**Do SDK spans from Claude's OpenTelemetry export pass through Anthropic on the way to my collector? And can a HIPAA org use any of this?**

SDK spans go directly from your environment to your exporter. After delivery, exported data is held by the service that you chose, outside Anthropic, so that service's retention and access controls govern it.

OpenTelemetry export on the Claude API's `/v1/messages` endpoint is not HIPAA eligible. Organizations with HIPAA readiness enabled can still export metadata. For zero data retention (ZDR), the feature is rated eligible, with each span having the same ZDR eligibility as the feature that produces it.